**I use both Claude Code and claude.ai. Where does each one keep what it remembers between sessions, and do they work differently?**

The location differs between the two products. Claude Code reads CLAUDE.md files throughout a codebase, whereas claude.ai keeps memory in its settings.

Both are implementations of written memory, meaning notes that carry details from one conversation to another, as opposed to knowledge stored in the model's weights. The process is the same in each product: Claude writes important information down, and a later instance of Claude reads it back at the start of the next conversation. For Claude Code the place to look is the CLAUDE.md files in your codebase, and for claude.ai it is the settings.